A "perpetual" confidentiality term may be cut to a reasonable period in some jurisdictions, and an indemnity covering the indemnitee's own negligence is void in some states. Either point can put a team's playbook preference at odds with the law governing a vendor contract. Both are listed, each with a `[jurisdiction — verify]` tag, among the divergences in the jurisdiction delta check of vendor-agreement-review, a commercial-legal skill in Anthropic's claude-for-legal GitHub repository.